**Q: For testing whether my skill triggers, I assume short clean prompts like "Create a chart" are best, since they isolate the intent. Is that how skill-creator does it?**

No. The skill-creator skill in Anthropic's claude-plugins-official repository lists "Create a chart" and "Format this data" as bad examples. Its trigger eval queries, the prompts that test whether Claude invokes a skill, must be realistic requests that a Claude Code or Claude.ai user would actually type. They should be concrete, with details such as file paths, context about the user's job, column names and values, company names, URLs and a little backstory. Lengths should vary, and some may be lowercase or contain abbreviations, typos or casual speech. The skill also says to focus on edge cases rather than clear-cut ones.